Who completes the purchase when an in-app assistant has added everything to the cart? The customer does, by confirming a staged summary in the app, since the assistant itself places no order. If checkout is hosted, the link travels from the back end to the host, which displays it, and the model is kept out of that path. This hand-off is how checkout works in the shopping agent of Claude for commerce, the open-source blueprint for commerce agents built on Claude.